Tasting notes on a brewery's taproom kiosk are generated through plain HTTP requests to the Claude API from C#, with no Anthropic SDK involved. To match those requests with the kiosk's own timing records, the developer has been comparing timestamps by hand.

OpenTelemetry trace context replaces that workaround. It identifies the span (the record of one operation) that is active, and it can be written into the headers of the outgoing request:

```csharp
new TraceContextPropagator().Inject(
    new PropagationContext(Activity.Current?.Context ?? default, Baggage.Current),
    request,
    (carrier, key, value) => carrier.Headers.Add(key, value));
```

The `PropagationContext` combines two values: the context of the current `Activity`, or `default` when no activity is current, and `Baggage.Current`. The lambda adds each key and value to the request's headers. This approach connects Claude API spans to the application's traces for raw HTTP and for any client other than the Anthropic SDK.